# Design note: a job that tracks configuration changes with the Claude for Government Compliance API

**Goal.** An admin team wants a monthly summary of changes to seat tiers and connectors in its Claude for Government tenant, built from the activity records that the Compliance API returns.

**Constraint: the 30-day window.** Release 2026.10.14.1 limited the Compliance API to the most recent 30 days of activity. A request that reaches further back does not fail. It succeeds and contains only events from the last 30 days.

Two design decisions follow:

- The job runs more often than every 30 days and saves what it fetches, because a 31-day month does not fit in the window.
- The job does not read a successful response as proof that the whole requested range was covered. An absence of older events says nothing about whether they happened.

**Seat tier data.** Release 2026.10.14.1 also gave seat tiers a **Default model** setting and an **Always start with the default model** option, the latter needing Claude Desktop 2.110.0 or later. The seat tier create and update activities include both settings, so the summary can report them.

**Connector data.** In release 2026.10.14.2, the **OAuth (pre-registered app)** option for connectors under Config > Integrations gained **Callback port** and **Callback host**. They serve sign-in providers that accept the redirect only on a registered port or host. The Compliance API records both values, which puts them within the job's scope too.